A plain request to Claude is how a developer starts building a SumUp payment integration. Someone with a point-of-sale app might write "Integrate SumUp card payments into my Android POS app", while a shop developer could try "Add SumUp online checkout to my e-commerce site". For remote reader control there is "Set up SumUp Cloud API to control a Solo card reader remotely", and for server work "Add SumUp payment processing to my Node.js backend". All four are the example prompts given for the SumUp plugin in the Claude plugin marketplace.